**Identifying a widget copy for the supersession election**

When several copies of an MCP App widget are live in one Claude conversation, each copy needs to know who it is and how new it is before the newest can be elected. How new it is comes from an election key that the server stamps on the tool result and the host delivers in the `toolresult` event. Who it is comes from the host context after `await app.connect()`, with `crypto.randomUUID()` as the fallback. In the `@modelcontextprotocol/ext-apps` TypeScript SDK, the field holding that ID is `hostContext.toolInfo`:

```ts
const instanceId = app.getHostContext()?.toolInfo?.id ?? crypto.randomUUID();
```